Does a team that fetches tickets on a schedule get to deploy its Claude classification script as it stands? It does not, and neither does a team whose support ticket system triggers routing through webhook events. The scheduled design (pull-based) and the webhook design (push-based) differ in scalability and ease of implementation, yet each carries the same requirement for Claude ticket routing: you need to wrap your script in a service.